**The App access list and Claude Duet for Mac**

An organization's App access list also applies to Claude Duet for Mac, the app that gives Claude Duet its own window on a Mac with Apple silicon and macOS 26.5 or later. The list has one exception: it doesn't apply when a member shares their screen on a call. This matters to admins on Team plans and on Enterprise plans, where the Mac app is in private beta. On those plans, Claude Duet must also be on for the organization before members can use the app.